The memory extractor in Anthropic's "A guide to the anatomy of effective commerce agents" (September 2, 2026) is a separate agent that pulls lasting facts out of a conversation. It reads only the user's and the assistant's text, never tool results, so a product description or a review can't become a fact about the user. Because it is separate, it can be prompted precisely. Its prompt names what counts as a fact, such as a stated size, a dietary constraint, a fulfillment preference, or a merchant's usual materialized views, and what doesn't, such as anything from a listing or a one-off detail.